**Q: Our scheduled task is supposed to send a file to a managed MCP server, and nothing moves. Also, how big can files be?**

It may be waiting for approval. Claude Desktop v19.56994.1 (December 22, 2026) changed file transfers with managed MCP servers in third-party (3P) deployments, where those transfers are turned on. Claude asks once per server before the first file it sends, and also before the first file it saves. Until a user approves, a scheduled task moves no files.

The size limits differ slightly by direction. With that release, Claude can send files of up to 499 MB and save files of up to 500 MB.